**Producing an Excel workbook from a custom skill**

Suppose your own uploaded skill holds valuation logic and you want Claude's result as a spreadsheet. The approach taken in the Claude Cookbook notebook "Building custom Skills for Claude", published October 15, 2025, is to load two skills in the same request: yours, and a pre-built one from Anthropic that handles Excel. That second skill is `xlsx`. Both are listed under `skills` in the `container` argument of the Python SDK's beta call `client.beta.messages.create`, each at version `"latest"`.

```python
# modeling_skill_id: skill_id from uploading the custom skill
container = {
    "skills": [
        {"type": "custom", "skill_id": modeling_skill_id, "version": "latest"},
        {"type": "anthropic", "skill_id": "xlsx", "version": "latest"},
    ]
}
```